Response quality declines as a conversation gets longer, so a small active context has value on the Claude API apart from the question of whether the history still fits. One way to keep it small is to exchange the older turns for a summary generated by Claude on the server. The Claude API calls this compaction and provides two beta forms of it: compaction on demand and compaction at a token threshold.